A portfolio manager named Tobias is reviewing his holdings and wants an outside view on two questions: what each stock is worth and how durable each company's competitive advantage is. He would like that view inside the conversation where he is already analyzing the portfolio with Claude. The Morningstar Connector in Claude for Financial Services supplies it. Connectors are integrations that link Claude directly to financial data providers, and the Morningstar one offers investment research, fair value estimates, economic moat ratings and proprietary analytical metrics. After setting up the Morningstar integration, Tobias can ask Claude to pull the fair value estimate and economic moat rating for a holding into his analysis, with no need to switch platforms.